**How to share a Claude Code channel with other people**

A channel, the kind of MCP server that pushes chat messages, alerts or webhooks into a Claude Code session, becomes installable and shareable once it is packaged. Channels are a research preview feature, and a Team or Enterprise organization must explicitly enable them before its members can use one.

**Step 1: study a finished channel.** The `anthropics/claude-plugins-official` repository on GitHub keeps working implementations in its `external_plugins` directory. They contain complete server code, covering pairing flows, reply tools and file attachments.

**Step 2: wrap the server in a plugin and publish it.** The plugin is the installable package, and the marketplace that you publish it to is where users get it.

**Step 3: have each user install the plugin.** The command for that is `/plugin install`.

**Step 4: have each user switch the channel on.** Enabling is a separate action from installing, and it applies per session. The flag takes the plugin name and the marketplace name:

```bash
claude --channels plugin:<name>@<marketplace>
```

**Step 5: account for the allowlist.** Publishing does not approve a channel. Claude Code keeps an approved allowlist, and by default it consists of the channel plugins in `claude-plugins-official`. A plugin in your own marketplace is absent from that list, so running it still requires `--dangerously-load-development-channels`, the same flag used to load an unpackaged server during development:

```bash
claude --dangerously-load-development-channels server:webhook
```

That command loads a local server named `webhook`. When you write installation notes for a channel in your own marketplace, mention the development flag next to the install and enable steps.